**Q: I'm new to this. My coworker wants to try our Claude sign-in button but can't get in. The Console shows "Test users only." What do I change?**

Add your coworker's email address to the app's **Test users** list. In the Sign in with Claude beta, an OAuth app has a **Who can link** setting on its **Settings** tab in the Claude Console. When it reads **Test users only**, sign-in fails for people who aren't on that list.

For the same reason, show the sign-in button only to test users while this setting applies, for example by checking a cookie. Otherwise every visitor to your login page sees a button that fails for them.